**Is Claude's thinking still beta, and does it qualify for ZDR?**

*My notes say thinking is a beta limited to the first-party API. Also, what's its ZDR status?*

Your notes need updating. Thinking, the feature that lets Claude reason through a problem before answering, has stable status on seven platforms:

- Claude API
- Amazon Bedrock
- Amazon Bedrock (bedrock-runtime)
- Claude Platform on AWS
- Claude Models on Google Cloud (Anthropic managed)
- Claude Models on Google Cloud (Google managed)
- Microsoft Foundry

On your second question, thinking is eligible for zero data retention (ZDR). The eligibility comes with an exception: restrictions apply to Covered Models, so check whether the model you use is one of them.